A monitoring tool for a translation agency pairs the start and finish of each review to chart how long grading takes. It crashes with a missing-key error whenever a project manager cancels a job early.

The cause is a special case in Claude Managed Agents (beta). With an outcome, a separate grader scores work against a rubric, and `span.outcome_evaluation_end` normally carries an event ID in `outcome_evaluation_start_id`. If a `user.interrupt` arrives before evaluation started, the end event is still emitted with the result `interrupted`, but `outcome_evaluation_start_id` is an empty string rather than an event ID.

Check the value before using it as a lookup key. In this Python, `event` is the end event as a dictionary and `starts` is the tool's own map of start events by ID:

```python
start_id = event["outcome_evaluation_start_id"]
start = starts[start_id] if start_id else None
```